**`AgentInput` fields**

`AgentInput` is the input type of the built-in `Agent` tool in the TypeScript Agent SDK, the tool that launches a new agent for multi-step work. Only `description` and `prompt` are required. The `team_name` field is deprecated and ignored, and `mode` is deprecated and ignored on Claude Code v2.1.212 or later.

```typescript
type AgentInput = {
  description: string;
  prompt: string;
  subagent_type?: string;
  model?: "sonnet" | "opus" | "haiku" | "fable";
  effort?: "low" | "medium" | "high" | "xhigh" | "max";
  run_in_background?: boolean;
  name?: string;
  team_name?: string; // Deprecated; ignored
  mode?: "acceptEdits" | "auto" | "bypassPermissions" | "default" | "dontAsk" | "plan"; // Deprecated; ignored
  isolation?: "worktree" | "remote";
};
```